Choosing among Claude models means weighing what each can do against what it costs. Someone who finished the Claude API quickstart with the model from the sample code, and now wonders whether another one suits the project better, needs those two factors compared. On Claude Platform, the place that sets Claude models against each other by capability and cost is the Models overview.